# Troubleshooting the Admin API: missing objects and rejected calls

These entries apply to `client.beta.organization` in the Anthropic Python SDK (`anthropic>=1.1.0`), used by an admin of a Claude Console organization.

**An invited person can't be found.**

```python
teammate = next(iter(client.beta.organization.users.list(email=INVITE_EMAIL)), None)
```

When `INVITE_EMAIL` belongs to someone whose invite is still pending, `teammate` is `None`. `users.list()` includes a person only after they accept. Skip the role change for now, and run `client.beta.organization.users.update(teammate.id, role="developer")` once the lookup succeeds.

**An API key points at a workspace that isn't listed.** You built a map from `client.beta.organization.workspaces.list()`, and some key's `scope.workspace_id` has no match. That ID is the default workspace, which the list call doesn't return. Label it with a fallback:

```python
workspace_names = {w.id: w.name for w in client.beta.organization.workspaces.list(limit=1000)}
where = workspace_names.get(key.scope.workspace_id, "Default")
```

**Service account calls are rejected while other calls work.** A service account is a non-human organization member for CI jobs and backend services. Check the credential: an Admin API key (`sk-ant-admin01-...`) is refused on these endpoints, which take only the `org:admin` OAuth credential. Run `ant auth login --profile admin --scope org:admin` and build the client with `profile="admin"`.

**You aren't sure that a service account name is valid.** The `name` field is a slug, so `CI Research` doesn't qualify and `ci-research` does. Use lowercase letters, digits and hyphens only, and pick a name that isn't already taken in the organization.

**Something created seconds ago returns 404 or is absent from a list.** The service account endpoints can trail creation briefly. Catch `anthropic.NotFoundError` and retry when the call refers to an object that you just made.